**Confirming every call to one tool, in any mode**

Some users want to see a prompt each time Claude calls a particular MCP tool, even while working in Auto mode or bypass permissions mode. The cost falls on scheduled tasks: a run that reaches the tool pauses until the user responds, except when the user already allowed the tool for that task. For a tool that has no policy entry, Claude Desktop on 3P offers this from version 20.12914.0 wherever Auto mode is available. The user opens the server's page and sets the tool to **Always ask**.